Python's `None`, given as the value of `"system"` in an `agent_with_overrides` dictionary, clears the agent's system prompt for one Claude Managed Agents (beta) session. A `"model"` entry in the same dictionary swaps the model, here to `claude-sonnet-5-6`, while `"id"` names the agent being adjusted.

```python
session = client.beta.sessions.create(
    agent={
        "type": "agent_with_overrides",
        "id": agent.id,
        "system": None,
        "model": {"id": "claude-sonnet-5-6"},
    },
    environment_id=environment.id,
)
print(session.agent.model.id, session.agent.system)
```

The printed values come from the resolved configuration, with both overrides applied.